**Q: The function is named `create_sdk_mcp_server()`, so I guess my tools run in a separate server process that I have to launch and watch?**

They run inside your own application. In the Python Claude Agent SDK, `create_sdk_mcp_server()` bundles functions decorated with `@tool`, and the SDK executes those functions locally, in the same process as your code, with no subprocess.

When the model decides to call one of these tools, the SDK runs the function in that process and sends the result back to the model. You hand the bundle to the agent through the `mcp_servers` option of `ClaudeAgentOptions`:

```python
mcp_servers={"research": research_server},
```

In this example, `research_server` is the object that `create_sdk_mcp_server()` produced.